Risk levels in self-hosted Claude Managed Agents decide which sessions flagged by risk detection, the feature that checks agent sessions for risky acts, reach your inbox. A **High risk** session is flagged and goes in the email after a daily check, provided email is set up. A **Medium risk** session is flagged too, but no email is sent. Dismissed sessions, whose flag an administrator removed, aren't emailed.